Oyelaran has just told Claude Desktop on third-party (3P) which Claude model sits behind his company's gateway alias. He wants proof that the app accepted the mapping, not a guess based on how the picker looks.

The mapping is the `behavesAs` value on the alias's `inferenceModels` entry, and the diagnostic report shows whether it is in use:

1. Go to **Help > Troubleshooting > Generate Diagnostic Report**.
2. Click **Export to file**.
3. Open the saved `.zip` file and read `model-selection.txt`.

Each entry's `behavesAs` line says whether the picker uses the value. If the line shows `(the picker offers that model's options)`, the picker uses it, and the alias has the named model's controls. The `behavesAs` field requires Claude Desktop 4.29.0 or later, so Oyelaran should also make sure his devices meet that version.